The author of a knitting-pattern explainer already knows where the slow Claude API call lives and how quick it should become. Being interviewed about that again would waste her evening, so she puts it all on one line:

```
/claude-api latency-optimize src/explain get replies under 6 seconds
```

Whatever follows the subcommand is taken as the request, whether it is a path, a change to try, a target or a question. The workflow in the `claude-api` skill starts from that text and does not ask for it a second time. Had she asked for faster replies in ordinary words and been led to the same workflow, her sentence would be read the same way.

She never said how deep the investigation should go. For gaps like that, the workflow does the sensible thing, says what it assumed, and carries on.